**After a policy edit, retest sandbox DNS**

Any change to your Kubernetes network policies, as well as the initial install, calls for the DNS checks described in the release archive's documentation for self-hosted Claude Managed Agents. A sandbox that started successfully may still have cluster DNS, since the startup checks can fail to notice it. The risk is data leaving through lookups once a policy hands DNS to every pod. In `closed` and `gateway` egress modes, carve the sandboxes out of such a policy by their label, `anthropic.com/role: sandbox`.